`CLAUDE_CODE_DISABLE_ADAPTIVE_THINKING` is a Claude Code environment variable that applies to Opus 4.6 and Sonnet 4.6. Setting it to `1` disables adaptive reasoning on those two models, which then fall back to a fixed thinking budget controlled by `MAX_THINKING_TOKENS`. It does nothing on Fable models, Sonnet 5 and later, Haiku 5.5, or Opus 4.7 and later, because those always use adaptive reasoning.

```bash
export CLAUDE_CODE_DISABLE_ADAPTIVE_THINKING=1
claude
```